# Choosing a tool in the SurveyMonkey plugin for Claude

The SurveyMonkey plugin in the Claude marketplace lists 20 tools, each a named operation available in Claude. Sorting them by purpose shows which names fit a given task.

| If the task is to | The relevant tools are | Count |
|---|---|---|
| Build or edit a survey | `generate_survey_plan`, `create_survey`, `update_survey`, `add_page`, `add_question`, `edit_question`, `delete_question`, `reorder_questions` | 8 |
| Collect or analyze responses | `create_weblink_collector`, `get_response_count`, `get_responses`, `get_response_summary` | 4 |
| Look up a survey or its contents | `search_surveys`, `get_survey`, `get_page`, `get_pages`, `get_question`, `get_questions`, `get_question_types` | 7 |
| Get server information | `get_server_info` | 1 |

The verbs at the start of the names give a second way to find a tool. Half of the 20 tools begin with `get_`: six of the lookup tools, three of the response tools and `get_server_info`. Two begin with `add_`, one for pages and one for questions. Another two begin with `create_`, and they fall in different groups, since `create_survey` is a building tool while `create_weblink_collector` belongs with collection.

Each remaining verb occurs once. The only listed tool that starts with `delete_` is `delete_question`, and the only one that starts with `edit_` is `edit_question`. The same holds for `update_survey`, `reorder_questions`, `generate_survey_plan` and `search_surveys`, the last being the one lookup tool whose name does not start with `get_`.